An accounting software company has a legacy zero data retention (Legacy ZDR) arrangement. One Claude API workspace serves both an invoice parser and a new report writer that needs Claude Fable 5. A developer expects that turning on storage will touch only the report writer's traffic.

The setting is wider than that. Claude Fable 5 is a Covered Model, requiring 30-day retention unless the organization qualifies for zero data retention with it. Enabling 30-day retention for a workspace covers that workspace's requests to every model, not only Covered Models, so the parser's requests would be included. Other workspaces keep Legacy ZDR, so placing the report writer in a different workspace leaves the parser unaffected.

The default workspace needs extra care. Retention there can also cover requests from people who signed in with a Claude Console account without choosing a workspace.